A procurement specialist, Graham, is filing paperwork for a security agent that will run inside Claude Cowork on employee computers. His form asks whether the agent is covered by the company's Claude contract or needs its own supplier record, and he assumed Claude, since Claude Desktop performs the install.

The agent belongs under its own supplier. Endpoint detection and response (EDR) software run in the Claude Cowork virtual machine is a Third Party Feature under the organization's agreement with Anthropic. It is not part of Anthropic's Services. The organization chooses the security vendor and uses the EDR software under its own agreement with that vendor.

Graham lists the EDR vendor as the supplier and points to the company's agreement with that vendor as the one under which the software is used. The integration is in beta for Team and Enterprise plans on Claude Desktop.